Anthropic's connectors directory, the catalog of links between Claude and outside tools, is organized by connector rather than by individual application. As a result, a single entry can cover several related tools. The Atlassian connector is an example: it reaches both Jira and Confluence. A user who wants either of those apps in Claude should look for Atlassian in the directory instead of looking for the app by name.